Where do the prompts go in the meantime? A developer building an inventory-forecasting assistant for a bicycle-parts distributor raised this in a planning meeting. The team calls Claude on Amazon Bedrock, has begun turning on Anthropic's enterprise safeguards, and has postponed creating a storage bucket until the next sprint.

With Enterprise Frontier Safeguards (EFS), a beta on Bedrock, the gap has a defined answer. As long as the distributor hasn't connected its own Amazon S3 bucket, Bedrock stores copies of its prompts and Claude's responses in AWS-managed storage. That interim state doesn't count as EFS, and an `enabled` label in Bedrock doesn't change this.

If the team wants EFS in effect this sprint, the bucket work has to move up. AWS's EFS setup guide covers storage: https://docs.aws.amazon.com/bedrock/latest/userguide/anthropic-efs-enterprise-data-controls.html.